**Not re-picking the same folders every morning**

A freelance developer, Oskar, rotates among three client projects. Each time he starts work he selects the machine and hunts for the right directory again, using a sticky note of paths as a reminder.

Saved environments in the Code tab of Claude Desktop replace that note. A saved environment is an entry in the environment selector that records where Claude runs, so later Claude Code sessions can start there. A saved local or SSH environment also holds the folders Claude works in. Oskar can create one per client with **New environment**, then select the right entry to begin.

Saved local and SSH environments belong to Desktop's current layout. If he doesn't see them, he should check which layout he has and how to get the current one. A new session showing the environment above the prompt box signals the earlier layout, which has no saved local environments.